A platform engineer is deciding which systems to connect to an agent that will work unattended. He could give it only the code repository, or he could wire in much more, and he is looking for an example to compare against.

Ramp's internal background agent, Inspect, is one. Speaking with Boris Cherny in Anthropic's Office Hours interview "Building for the model that doesn't exist yet," Ramp CTO Rahul Sengottuvelu said Inspect is "basically a digital coworker." Ramp has tried to give it all the tools that a Ramp builder, meaning a product engineer or design person, would have. The list he gave includes GitHub, Linear, Slack, Datadog and Sentry, along with various other tools. Inspect runs on Modal in the background. The approach matches a goal Sengottuvelu stated earlier in the conversation: giving the model more tools, context and agency so that agents can almost be treated like a coworker.